# Worked example: adding MCP servers to Claude Code from JSON

Suppose you already have JSON configurations for several MCP (Model Context Protocol) servers. The Claude Code command `claude mcp add-json <name> '<json>'` registers each one directly. The JSON has to conform to the MCP server configuration schema, and it must be escaped properly for your shell.

The first server is a remote HTTP server with a static `Authorization` header:

```bash
claude mcp add-json weather-api '{"type":"http","url":"https://api.weather.com/mcp","headers":{"Authorization":"Bearer token"}}'
claude mcp get weather-api
```

The second line confirms that the server was added.

Next comes a stdio server, described by `command`, `args` and `env`:

```bash
claude mcp add-json local-weather '{"type":"stdio","command":"/path/to/weather-cli","args":["--api-key","abc123"],"env":{"CACHE_DIR":"/tmp"}}'
```

The third is an HTTP server with pre-configured OAuth credentials. Its JSON holds an `oauth` object, and the command takes the `--client-secret` flag:

```bash
claude mcp add-json my-server '{"type":"http","url":"https://mcp.example.com/mcp","oauth":{"clientId":"your-client-id","callbackPort":8080}}' --client-secret
```

If a configuration sits in a file, you can pipe it in by passing `-` where the JSON would go:

```bash
cat server.json | claude mcp add-json <name> -
```

Piping has two conditions. It needs Claude Code v2.1.327 or later, and you run the command outside a Claude Code session.

Any of these servers can go into your user configuration instead of the project-specific one. Add `--scope user` to the `claude mcp add-json` command to do that.